The cold-start-interview skill in Anthropic's corporate-legal plugin ends setup by telling the user which parts of the practice profile, the config file holding their answers, tend to change later. It names three as the most often adjusted after first setup: the M&A materiality thresholds, the disclosure schedule format and issues memo template, and the entity tracker cadence.